**C#: `ApiKey` turned into a bearer token and the gateway rejects it**

*On `Anthropic` 13.0.0, `ClientOptions.ApiKey` goes out as `Authorization`. The gateway isn't mine to edit. What should the constructor look like?*

Stop using `ApiKey` for the key and supply the header through `ExtraHeaders`:

```csharp
AnthropicClient client = new(
    new ClientOptions
    {
        ApiKey = null,
        AuthToken = null,
        ExtraHeaders = new Dictionary<string, string> { ["X-Api-Key"] = apiKey },
    }
);
```

Both `null` assignments do real work in the Anthropic C# SDK v13 (API version `2026-10-21`). They stop a credential found in `ANTHROPIC_API_KEY` or `ANTHROPIC_AUTH_TOKEN` from being sent along with your header. The Claude API accepts a key in `X-Api-Key` or in `Authorization`, so this pattern exists only for a proxy or gateway that reads `X-Api-Key`.